# The Two Layers of the Model Context Protocol

The Model Context Protocol (MCP), as of protocol version `2026-07-28`, separates what a message means from how the message travels. An MCP server is a program that provides context, and an MCP client is the component of an AI application that connects to a server and obtains that context.

**The data layer** covers meaning. It sets the schema and semantics that clients and servers share, including the ways a developer can pass context from a server to a client. Its underlying RPC protocol is JSON-RPC 2.0.

**The transport layer** covers delivery. It manages the communication channels and the authentication between clients and servers, which includes establishing connections, framing messages and keeping communication secure. Because it hides these details from the protocol layer, a JSON-RPC 2.0 message has the same format on every transport.

MCP supports two transports:

| | Stdio | Streamable HTTP |
|---|---|---|
| Channel | Standard input/output streams | HTTP POST for client-to-server messages, with optional Server-Sent Events for streaming |
| Reach | Local processes on the same machine | Remote servers |
| Notable property | Optimal performance, no network overhead | Standard HTTP authentication: bearer tokens, API keys, custom headers |

For Streamable HTTP, MCP recommends OAuth as the way to obtain authentication tokens. Server-Sent Events are an option for streaming and are not a requirement of the transport.

Two real servers illustrate the split. When Claude Desktop launches the filesystem server, that server runs on the same machine over stdio. The Sentry MCP server runs on the Sentry platform and is reached over Streamable HTTP. Their channels differ, yet both exchange messages in the one JSON-RPC 2.0 format that the data layer defines.